**Pairing session: two engineers at the Connect storage dialog**

Priya and Tom are connecting a Google Cloud Storage bucket for customer-owned storage, part of Enterprise Frontier Safeguards (EFS, in beta), which keeps Sealed Safety Data in their own cloud account.

**Tom:** Where do we start?

**Priya:** The Data retention page in the Claude Console, platform.claude.com/data-controls/retention. Pick **Organization** at the top, then **Connect storage**. First confirm that we're in the Anthropic organization whose workspaces will use the bucket.

**Tom:** It wants a provider.

**Priya:** That's right for Claude Platform, so select **Google Cloud Storage**. On Claude Models on Google Cloud (Anthropic managed) there's no provider question and the project number is prefilled. Seeing otherwise there means the wrong organization, and you'd open the Console from that project.

**Tom:** And if the option said **Not available yet**?

**Priya:** We'd contact our Anthropic account team, same as if **Connect storage** were missing or unavailable.

**Tom:** I'll paste the project ID.

**Priya:** Not yet. This screen takes the project's number, a new bucket name that's unlikely to be in use, and the region, which stays `us-east5` unless we select another. Check all three, because after **Continue** the only way to change them is to delete the storage destination and connect again.

**Tom:** Where does the ID go?

**Priya:** Under **Terraform**. Enter it, download `customer-bucket-setup-gcs.tf` to an empty folder, and run the two `terraform` commands that the dialog shows with our values. Then we test the result.

**Tom:** Could a script skip the Console?

**Priya:** Not entirely. The Admin API registers the bucket and later activates it, but the Terraform file you apply in between still comes from the Console.